**Old turns out, recent reasoning still valid**

A long agent session needs to shrink, but Claude's thinking in the last several turns is worth holding on to. On a model with preserved thinking, a summary from your own code would invalidate it, so have the Claude API write the summary. Remove the summarized messages and open the `messages` array with the block you got back, leaving the recent turns after it. The feature is called on-demand compaction, the block is a compaction block, and its conditions for kept thinking must be met.